**Payroll in Arfiti Estonia: included or not?**

Included. Arfiti Estonia, the Estonia country pack for the Arfiti ERP in the Claude plugin marketplace on claude.com, covers gross-to-net payroll, which is the calculation that runs from gross pay down to net pay. The plugin's listing pairs that payroll work with the Estonian TSD declaration, in the words "gross-to-net payroll with the TSD declaration". Payroll is one of several areas that the plugin handles for Estonia, alongside the monthly VAT return, the annual report and a guided build of a full year's books.